**Where Spotify presented its bets on developer experience for agents**

Spotify's bets on developer experience (DevEx) for agents were the subject of a London session at Code with Claude. The speaker was the company's Chief Architect & VP of Engineering, Niklas Gustavsson. His session carried the title "Coding is no longer the constraint: scaling DevEx to teams and agents at Spotify," a reference to the claim in its description that Spotify's constraint had shifted from writing code to orchestrating it.